`launch flags: a custom system prompt, a tool allowlist, or restricted settings` is one reason that Claude Code can show in parentheses after `Cannot switch renderers in this session`. It means the session was started with a flag that Claude Code doesn't pass back to the process that `/tui` would restart. These flags include `--system-prompt`, `--system-prompt-file`, `--append-system-prompt-file`, a `--tools` allowlist, `--setting-sources`, and `--permission-prompt-tool`. Run `/tui` in a session started without them.